A video hosting startup manages its Claude Tag service logins from code. A colleague's AWS-style credential shows up in the listing, but the script that renames entries fails on it every time.

The Claude Tag API, in beta for Claude Enterprise organizations only, can add four types of credential to a Bundle: `bearer`, `basic`, `gcp_service_account_key` and `oauth2_jwt_bearer`. The type is stored in `auth.type`. A credential whose `auth.type` is anything else is read-only, and `aws_sigv4` and `oauth2_authorization_code` are two examples.

The colleague's credential has type `aws_sigv4`, so its `read_only` field is `true`. The API can still read it, but an update or delete returns `400` with `credential_read_only`. The rename has to be done by a person in claude.ai, and the script can pass over any credential marked read-only.